`.appAttest(clientID:)` takes the client ID of your app integration, the registration created for the app in the Claude Console, and turns on App Attest authentication in Claude for Foundation Models, the beta Swift package. It works on physical devices only. Neither the Simulator nor hardware lacking a Secure Enclave is able to perform App Attest, so switch to `.apiKey` for Simulator runs and return to `.appAttest` on a device.

```swift
ClaudeLanguageModel(
  name: .sonnet5,
  auth: .appAttest(clientID: "clid_...")
)
```